**`org:billing_attribution`: deprecated status and leftover differences**

`org:billing_attribution` is a deprecated Claude Platform OAuth (beta) scope, and apps should request `billing:attribution` in its place. Connections that customers approved under the old scope differ in two ways at revocation. Sending one of their access tokens as `token` to `https://auth.claude.com/v1/oauth/revoke` ends that token alone, so closing the connection takes `connection_id` or `user_profile_id`. And after such a connection ends, its access token might keep working until it expires.